**Q: How many tools come with the LSEG Connector, and what do they cover?**

The Claude marketplace listing for the LSEG (London Stock Exchange Group) Connector names 20 tools. Going by their names, they fall into several groups. Pricing tools include `fx_spot_price` and `bond_price`, curve tools include `interest_rate_curve` and `credit_curve`, and the volatility surface tools are `fx_vol_surface` and `equity_vol_surface`. Fixed income appears in `fixed_income_bond_reference` and `fixed_income_risk_analytics`. The 20 also include a consensus tool (`qa_ibes_consensus`), a macroeconomic tool (`qa_macroeconomic`), a company fundamentals tool (`qa_company_fundamentals`) and a headline tool (`insight_headlines`).